**Before I write any update code: what decides whether the Claude Tag API will accept a change to a Bundle at all?**

Two separate checks matter in the Claude Tag API, which is in beta and available to Claude Enterprise organizations only. Both concern a Bundle's contents: its instructions, repositories, plugins, credentials, and domain entries.

The first check is the Bundle itself. The on-call Bundle refuses content changes, a Bundle with an unsupported attachment (such as one to a project) allows only deleting credentials, and Bundles that Claude Tag manages for itself return `404`.

The second check is your organization. Some Claude organizations have restricted changes and can't add repositories, plugins, credentials, or domain entries to a Bundle, even one that is otherwise editable.